**It's late, tool calls still succeed, and the new tunnel pods are stuck. Can the fix wait until morning? (Claude Enterprise MCP tunnel, Kubernetes.)**

Fix it now. The remaining old pods serve only until they restart, so working calls don't mean that the tunnel is safe to leave. When new pods don't become Ready, correct whatever stalled the rollout immediately.

For this tunnel, Ready means that a pod is connected to Anthropic. The change counts as complete only when two conditions hold: no old pod is left, and every new pod is Ready. List the pods with this command, using your own install name if it isn't `mcp-tunnel`:

```bash
kubectl -n mcp-tunnel get pods -l app.kubernetes.io/component=gateway
```